Mei is building a meeting bot for Windows and wants its next step to run only after Zoom has accepted its credentials. The `AuthServiceEventListener` template in the Windows Meeting SDK guide of the partner-built Zoom plugin (anthropics/knowledge-work-plugins) does this with a function pointer.

Its constructor takes `void (*onComplete)()` and stores it in the private member `onAuthComplete`. The authentication result then arrives in `onAuthenticationReturn(AuthResult ret)`:

```cpp
AuthServiceEventListener::AuthServiceEventListener(void (*onComplete)())
    : onAuthComplete(onComplete) {}

void AuthServiceEventListener::onAuthenticationReturn(AuthResult ret) {
    if (ret == AUTHRET_SUCCESS) {
        std::cout << "[AUTH] Authentication successful!" << std::endl;
        if (onAuthComplete) {
            onAuthComplete();
        }
    } else {
        std::cout << "[AUTH] Authentication failed: " << ret << std::endl;
    }
}
```

Two conditions must hold before the stored function runs: `ret` equals `AUTHRET_SUCCESS`, and the pointer is non-null. For any other result, the method logs the failure together with the `ret` value and leaves the callback uncalled. Mei passes her next step to the constructor.